**`Enterprise managed settings` as the source of a `/sandbox` error in Claude Code**

`Enterprise managed settings` is one of the sources that the **Setting sources** line of Claude Code's `/status` command can list. If it appears after `/sandbox` stops with `Sandbox settings can't be changed here`, an admin needs to change the keys behind the error. The Bash sandboxing keys in question are `sandbox.enabled`, `sandbox.autoAllowBashIfSandboxed`, and `sandbox.allowUnsandboxedCommands`, and any one of them set in managed settings blocks the command.